**Decision guide: will this transfer fit Claude's file limits?**

File transfers with connectors, in beta, move files between Claude and a connected app. They are rolling out gradually on Pro, Max, and Ultra plans, and Team and Enterprise owners must turn them on. The limits depend on the direction and on where you work.

| Action | Size limit | Files at a time |
|---|---|---|
| Send from Claude Code on your computer | 500 MB each | 8 |
| Send from chats or Claude Code on the web | 500 MB in total; attached files 400 MB each | 10 |
| Save from an app | 500 MB each | 10 |

**One 450 MB file.** It is too large to attach in a chat, but it fits the per-file limit in Claude Code on your computer.

**Nine 40 MB files.** A chat can send them together, at 360 MB in total. Claude Code on your computer stops at eight.

**Three 200 MB files in a chat.** Together they exceed 500 MB, so ask Claude to send them one at a time.

**A folder.** Claude can send files only.

**A photo.** One that you attach may be sent as a smaller copy.

**A file named like a credential, such as `.env` or `.pem`.** Claude Code refuses most of these unless you attached the file yourself.

**A download.** Most files get five minutes to download. Claude Code appends `.bin` or `.txt` to some types, such as `.html`, and you rename the file to open it.

The app can be stricter than Claude, with a lower size limit or only some accepted file types.